**Q: Can someone show me what a starter Claude Code policy file looks like? The machine has none yet and runs Claude Desktop on third-party (3P).**

Start your `managed-settings.json` from this:

```json
{
  "parentSettingsBehavior": "merge",
  "env": {
    "HTTPS_PROXY": "http://proxy.example.com:8080"
  }
}
```

If you were asked to set an environment variable, replace the `HTTPS_PROXY` line with yours. If you were asked to set a key, put it in place of the whole `env` block. Keep the `"merge"` line: without it, Claude Code by default ignores the managed policy values that Claude Desktop supplies, such as sandbox limits and allowed MCP servers. This template is meant for a machine's first Claude Code managed settings; where settings already exist, add your key to those.